# The working folder as a safety boundary in Claude Cowork

Claude Cowork is an autonomous tool: Claude works on a task with access to files, apps and connectors. Two confirmations are built in. Claude always asks before it deletes a file, and in the default permission mode it also asks before it sends or shares anything. These confirmations are the baseline. The user is expected to add precautions on top of them, and the first precautions concern the folder.

The folder that a user points Claude at sets the limit of what Claude can read, what it can write and, once the user confirms, what it can delete. For that reason, choosing the folder is the single highest-leverage safety decision in Cowork.

A dedicated working folder is the right choice. The user creates a folder for the job, moves or copies in only the files that the job needs, and points Claude there. Catch-all locations such as Documents, Downloads or Desktop are poor choices, because handing one over is like letting a new colleague rummage through every file the user owns.

Irreplaceable files need one more step before work begins. A file counts as irreplaceable when it matters and no fresh copy can be regenerated, as with old client deliverables or contracts that can't be re-issued. A copy of each such file belongs somewhere Cowork can't reach:

- a cloud backup
- a separate folder
- a drive that isn't connected

The deletion prompt doesn't remove the need for this backup. Claude won't delete without asking, but a user who clicks through the wrong confirmation still loses the file.